# Worked example: summarizing a Claude API spend limit increase request with curl and jq

An administrator has the ID of one spend limit increase request and wants a compact view of its outcome. The Claude API endpoint for retrieving a single request is Get Spend Limit Increase Request, reached with `GET /v1/organizations/spend_limit_increase_requests/{spend_limit_increase_request_id}`. The command below pipes the JSON response into `jq`, a command-line JSON filter, and keeps seven values.

```bash
curl https://api.anthropic.com/v1/organizations/spend_limit_increase_requests/$SPEND_LIMIT_INCREASE_REQUEST_ID \
    -H 'anthropic-version: 2026-10-21' \
    -H "Authorization: Bearer $ANTHROPIC_API_KEY" \
  | jq '{status, period, resolution, created_at, resolved_at,
         scope: .spend_summary.scope, source: .spend_summary.source}'
```

The `anthropic-version` header is optional for this endpoint and takes a string; the administrator includes it with `2026-10-21`.

Applied to the endpoint's example response, the filter produces the following values, laid out compactly here:

```json
{
  "status": "approved",
  "period": "daily",
  "resolution": {"type": "decision"},
  "created_at": "2019-12-27T18:11:19.117Z",
  "resolved_at": "2019-12-27T18:11:19.117Z",
  "scope": {"type": "user", "user_id": "user_01WxYzAbCdEfGhJkMnPqRsTu"},
  "source": {"type": "user", "user_id": "user_01WxYzAbCdEfGhJkMnPqRsTu"}
}
```

The first five values come from the top level of the response. This example request is approved, its period is daily, and its `resolution` is an object whose `type` is `"decision"`, so a script that wants the bare word would read `.resolution.type`. The two timestamps are strings with millisecond digits and a trailing `Z`.

The last two values sit one level down, inside `spend_summary`, which is why the filter spells out their paths. Both `scope` and `source` are objects in the example, each pairing a `type` of `"user"` with a `user_id`.